**Security briefing: privileges and boundaries in a Kubernetes install of self-hosted Claude Managed Agents**

Four parts of this install shape its security: who runs it, how the namespaces are labeled, how sandboxes trust the dispatcher, and what sandboxes can reach. A sandbox is the pod where one session's shell and file tools run. The dispatcher is the component that assigns those pods.

*Installer rights.* The install creates namespaces, Roles, and a ClusterRoleBinding, so the person running it needs cluster-admin rights or the equivalent.

*Pod security.* The server namespace, `cma-server`, and the sandbox namespace, `cma`, get identical labels:

```bash
kubectl label namespace cma pod-security.kubernetes.io/enforce=restricted pod-security.kubernetes.io/enforce-version=latest
```

*Secret values.* Each server Secret is created with `kubectl -n cma-server create secret generic <name> --from-env-file=/dev/stdin`, and a heredoc supplies the key-value lines.

*Dispatcher identity.* The dispatcher serves a certificate that `openssl req -x509` generates under `umask 077`. It uses an EC P-384 key, is valid for 825 days, and covers `cma-dispatcher.cma.svc` and `cma-dispatcher.cma.svc.cluster.local`. The certificate and key go into the TLS Secret `cma-dispatcher-tls`. The certificate also goes into the ConfigMap `cma-dispatcher-ca` under the name `ca.crt`. Both objects live in `cma`, and the local `tls.key` is removed after they exist.

*Network reach.* The standard install opens the public internet to sandboxes. A cluster's API endpoint usually has a public address, which puts it within their reach unless you block it. List that address under `egress.clusterCIDRs` in the values for the sandboxes' chart. On Google Kubernetes Engine, this command prints it, with your cluster's name in place of `my-cluster`:

```bash
gcloud container clusters describe my-cluster --format 'value(endpoint)'
```